The `ant` CLI takes an Amazon Bedrock bearer token, an alternative to AWS credentials, from the `AWS_BEARER_TOKEN_BEDROCK` environment variable. Combined with `ANTHROPIC_BEDROCK_REGION`, the latest version of `ant` sends the request to the `bedrock-runtime` endpoint:

```bash
AWS_BEARER_TOKEN_BEDROCK="your-bearer-token" \
  ANTHROPIC_BEDROCK_REGION=us-west-2 \
  ant messages create \
    --model us.anthropic.claude-opus-5-6 \
    --max-tokens 1024 \
    --message '{role: user, content: "Hello!"}'
```

Leave `ANTHROPIC_API_KEY`, `ANTHROPIC_AUTH_TOKEN`, `ant` profiles, Workload Identity Federation variables and settings for other cloud platforms unset, because they take precedence over the region and can send the request elsewhere.